To avoid breaking CI or scripted installs, and to avoid modifying `~/.claude/skills/` without the user's consent, @quickdesign/cli leaves its setup step out of `npm install`. That step is `quickdesign init`, which a person triggers intentionally, a single time per machine, on first use of the QuickDesign CLI. According to the README, the user is logged in after it finishes, and `quickdesign whoami` confirms this.